**The language server behind C# LSP**

The C# LSP plugin for Claude Code is powered by csharp-ls, a language server that its marketplace listing describes as Roslyn-based. A language server is the component that supplies code intelligence, and in this plugin csharp-ls fills that role for C#. The server is a separate install from the plugin itself, so both C# LSP and csharp-ls need to be present for Claude Code's C# support to work.